**A `keep-names.sh` or `cp` error while preparing a new Compose release**

`keep-names.sh`, the script that records database and volume names in `.env`, and `cp` can fail while you prepare a new release of self-hosted Claude Managed Agents on Docker Compose. Do what the error says, and add database or volume names to the old `.env` only if it asks. Then rerun only those two commands from the old Compose directory. Extracting the archive again would erase any fix to the new `docker-compose.yml`.